# How to check the configuration that the corporate-legal board-minutes skill reads

The board-minutes skill in the corporate-legal plugin of Anthropic's claude-for-legal repository drafts board and committee minutes, and it takes its context from a practice-level file. These steps follow what the skill instructs Claude to look for.

**1. Open the practice-level file.**

```
~/.claude/plugins/config/claude-for-legal/corporate-legal/CLAUDE.md
```

**2. Review `## Board & Secretary`.** Four items are loaded from under this heading:

- The minutes format is long-form narrative, action minutes or hybrid.
- The minutes template is extracted from seed documents and covers structure, resolution language and header format.
- The board composition and the committees are listed.
- The uses of written consents are recorded, together with any limits on them.

**3. Look at `## Matter workspaces`.** A matter workspace holds the context and files of a single matter. When `Enabled` is `✗`, which is the default for in-house users, the skill works from practice-level context and the matter machinery stays invisible.

**4. Choose a matter if workspaces are enabled and none is active.** Claude is told to ask which matter the work is for. You answer by saying `practice-level` or by running:

```
/corporate-legal:matter-workspace switch <slug>
```

**5. Know where matter files are read and written.** With workspaces enabled, the skill loads the active matter's `matter.md` for matter-specific context and overrides, and it writes outputs to this folder:

```
~/.claude/plugins/config/claude-for-legal/corporate-legal/matters/<matter-slug>/
```

Files that belong to another matter are never to be read unless `Cross-matter context` is `on`.